An engineer at a small investment firm supports analysts who read regulatory filings for a list of public companies. He wants one lead agent that hands each company to its own worker, behind a console that he hosts himself.

The Code with Claude workshop "The Research Desk", in the `research-desk/` folder of anthropics/cwc-workshops, builds this arrangement. It is an SEC-filings research desk on Claude Managed Agents behind a self-hosted Next.js console.

The participant first says hello to a bare agent that they wire up themselves. That same agent is then promoted, through a versioned update, into a head of research. The head of research dispatches one analyst session per ticker, the symbol that identifies a listed company. Dispatch goes through a custom tool that the participant's own server fulfils, so the engineer's server is part of each handoff.